`com.anthropic.models.messages` is the non-beta package of the Anthropic Java SDK, and it holds the classes for three Claude API tools: `MemoryTool20250818` for the memory tool, `ToolSearchToolRegex20251119` for tool search, and `WebSearchTool20260318` for web search with dynamic filtering on Claude 4.6 and later models. Older models, Vertex and Azure-hosted Foundry deployments use `WebSearchTool20250305` instead. The package pairs with `client.messages()`.

```java
import com.anthropic.models.messages.MemoryTool20250818;
import com.anthropic.models.messages.ToolSearchToolRegex20251119;
import com.anthropic.models.messages.WebSearchTool20260318;
```